**What kinds of dangerous code does Security Guidance look for?**

The Claude marketplace listing for the Security Guidance plugin says it detects eight major vulnerability categories. Those it names include command injection in GitHub Actions workflows, unsafe `child_process.exec()` calls, and use of `eval()` and `new Function()`. It also names XSS (cross-site scripting) vectors like `dangerouslySetInnerHTML` and `innerHTML`, Python pickle deserialization risks, and `os.system()` command injection. The plugin scans for dangerous patterns when Claude performs a Write, Edit, or MultiEdit operation, before the changes are applied.